**Claude Fable 5.1 at `low` effort in model comparisons**

Claude Fable 5.1 at `low` effort is often competitive with Claude Opus and Claude Sonnet models on cost per task, and it does so while scoring higher. Effort is the setting that balances intelligence, latency, and cost, with `high` as this model's default. The finding holds often, not always, so your own evals should settle it. Add this configuration to the comparison in any place where the plan was to run a smaller model at a higher effort level.